A UI designer for a home-improvement app needs a list of the visual components a shopping assistant might ask the app to display, so he can sketch each one.

For the shopping agent in Anthropic's commerce-agents repository, running on Managed Agents (beta), the list is its 7 presentation tools: `present_products`, `present_comparison`, `present_plan`, `present_guide`, `present_order_status`, `checkout` and `present_suggestions`.

These are custom tools that the host app executes, which sets them apart from the 13 storefront tools served by the business's MCP server. When the agent calls one, the app receives an `agent.custom_tool_use` event, renders it and replies with a `user.custom_tool_result`. In this repository `checkout` places no order and charges no card; it renders the cart for the host to complete, so the designer's checkout screen hands off to the app's own flow.